New hires at a consulting firm keep signing up for Claude on their own with work email addresses, and Siobhan in IT ends up with scattered accounts and workspaces she never set up.

Centralized management, in beta on Enterprise plans, lets a parent owner or admin stop this from the parent organization console at admin.claude.com, where company-wide settings live. On the Organizations page, under Security, Siobhan turns on Restrict organization creation. It stops anyone on the firm's verified email domains from creating a new organization, including a personal account.

The console has two places with similar names. The setting she needs is in the Security section of the Organizations page. The Security page in the side menu lists each organization's HIPAA status.